Home addresses, emergency contacts, bank accounts and general personal information are the subjects of six tool names in Remote's Claude marketplace listing. An address corresponds to `get_home_address` and an emergency contact to `get_emergency_contact`. Bank accounts are covered by `get_default_bank_account` and `list_bank_accounts`, while personal information has `get_personal_information` and `get_employee_personal_info`. All six belong to Remote MCP, the connector between AI tools and Remote's employment infrastructure.